**Q: I've been reading about the toml 0.10.2 dogfood run, and it sounds like the `isTable` bug in the rulebook port came from the inventory's own wording. Have I got that right?**

Yes. The run1-toml difference report in Anthropic's code-migration-kit-with-claude-code traced the defect in Translation A, the rulebook-based TypeScript port, to a gap in the inventory. Its rows said "plain-object guard" but then specified that guard as an exclusion list, "not a tz.ts class instance", which is not a plain-object test. A's `isTable` check consequently misclassified any class that wasn't on the list and treated it as a table.

The report described the defect as unreachable in decoder-produced data but wrong for user-supplied data, and queued it as Amendment 6 in its amendment queue.